Every morning a bakery's planning agent wants to know how much flour is left, a harmless lookup that the bakery's own Python code performs. The developer wonders whether she must send a go-ahead message before handing back the number. She doesn't have to, as long as the call is already permitted. In Claude Managed Agents, the lookup is a custom tool, and the request reaches the client as an `agent.custom_tool_use` event. When its `evaluated_permission` is `"allow"`, the whole reply is one `user.custom_tool_result` event, sent with the Anthropic Python SDK:

```python
client.beta.sessions.events.send(
    session.id,
    events=[{
        "type": "user.custom_tool_result",
        "custom_tool_use_id": event.id,
        "content": [{"type": "text", "text": call_tool(event.name, event.input)}],
    }],
)
```

`call_tool` is not part of the SDK. She writes it herself, taking the tool's name and input and returning the text. A call evaluated as `"ask"` is different: it needs a `user.tool_confirmation` first.